Kenji is building an invoice page for a print shop and wants small tags to flag which accounts are fine, which need a look and which are late. Anthropic's Small Business plugin defines these in its artifact style guide as the status pill. Despite the name, it is a small stamp-like tag, not a rounded pill-shaped badge: rectangular with a slight radius, uppercase and letter-spaced.

```css
.status {
  display: inline-block;
  padding: 0.15rem 0.55rem;
  border-radius: 3px;
  font: 600 var(--text-xs) var(--font-body);
  text-transform: uppercase;
  letter-spacing: 0.04em;
}
.status--good { background: var(--good-soft); color: var(--good); }
.status--warn { background: var(--warn-soft); color: var(--warn); }
.status--critical { background: var(--critical-soft); color: var(--critical); }
```

Only semantic colors are allowed, the ones kept separate from the accent and never repurposed for branding. Each variant sets its semantic color as text on the matching `-soft` background. A late account gets:

```html
<span class="status status--critical">Overdue</span>
```